The tax-season-organizer skill in Anthropic's small-business plugin tells Claude how to build a 1099 list: pull every vendor with USD 600 or more in payments, then note which ones QuickBooks marks as 1099-eligible and which are flagged by category heuristics. The accountant makes the final call. The skill warns against using only the QuickBooks "1099 eligible" tag, because many QuickBooks users never set it, and it holds that silently missing contractors is worse than over-flagging.